**Q: Say I make a change in regulatory-legal that doesn't square with my other settings. Does anything catch that, or is it on me to notice?**

The customize skill is written to catch it. In the regulatory-legal plugin of Anthropic's claude-for-legal repository, `/regulatory-legal:customize` tells Claude to flag the tension whenever a change would make the profile internally inconsistent.

The skill gives two examples. One is a regulator placed in scope when your jurisdiction footprint, the set of jurisdictions in your profile, contains none that the regulator covers. The other is a "weekly digest" paired with a materiality threshold, the filter on which regulatory changes get surfaced, that yields fewer than one item a quarter. In each case the two settings pull against each other, and Claude's instruction is to point that out.